Claude Cowork brings Claude's agentic capabilities to Claude.ai and the Claude Desktop app, and it is aimed at multi-step knowledge work beyond coding. In Claude Cowork, Claude does not simply answer one prompt after another. It takes on a complex task made of several steps and executes it on the user's behalf. The user delegates the work and later returns to a polished deliverable, such as a formatted document, a set of organized files, or synthesized research.